An engineer at a warehouse inventory company is writing her first Terraform file for Claude Platform on AWS. She already has the region in her notes and asks how little she can put in the provider settings.

For Claude Platform on AWS, the Anthropic Terraform provider needs four arguments, and none of them is optional:

```hcl
provider "anthropic" {
  platform       = "aws"
  aws_region     = "us-west-2"
  aws_account_id = "123456789012"
  workspace_id   = "wrkspc_01AbCdEf23GhIj"
}
```

`platform = "aws"` picks Claude Platform on AWS. `aws_region` holds the AWS region of her workspace, and `workspace_id` holds that workspace's ID. `aws_account_id` names the AWS account that her credentials must belong to; the provider stops when they come from any other account. She replaces the sample region, account number and workspace ID with her own values and keeps all four lines.